A facilities planner reviewing her plant's stored layout noticed that it gave no proportions for the building, and that the work areas were listed as plain rectangles. She asked whether the map in the daily report could still be drawn.

It can, under the floor layout contract of the claude-for-manufacturing plugin, which gives `daily-production-report` two geometric fallbacks. `Aspect` is the drawing's width divided by its height; when it is missing, the skill uses the bounding box of all zones. Each entry in `Zones` has a box, and outline points after the box are optional, meant for an irregular zone. When a zone has no outline points, the skill draws its box. The two zone forms are:

```
Name (x,y,w,h)
Name (x,y,w,h) [x1,y1 x2,y2 ...]
```

If one of her areas is irregular and lacks the bracketed points, it appears on the floor view as its box.